**I released a new version of my plugin through my own Claude Code marketplace, and my users are still on the old one. Don't plugins update themselves?**

For a marketplace that you run yourself, auto-update is off by default. It is a per-marketplace setting on the user's side that fetches new versions in the background, so it has to be turned on for your marketplace. Until then, users get a release by asking for it with `claude plugin update deploy-helper@your-marketplace`.

With auto-update on, Claude Code does what `claude plugin update` does: it refreshes the marketplace and installs the new copy when the plugin's version has changed. This happens on a delay after the session starts.